**The verify role in our EFS stack has `s3:DeleteObjectVersion`. Should that worry me?**

That permission is confined to the test folders. In the Enterprise Frontier Safeguards (EFS) CloudFormation template for a customer-held S3 bucket, `anthropic-efs-${RoleDigest}-verify` is the role behind "Test setup" in the Claude Console and later checks, and it is assumed with source identity `anthropic-efs-verify`. RoleDigest is the stack's 20-character identifier.

The role may put, get, delete and permanently delete objects, and list versions, only under `verify/` and `safeguards-data/verify/`. Beyond those folders it reads the bucket's configuration. Under `inventory/` and `safeguards-data/inventory/`, the only files it can read are `manifest.json` and `manifest.checksum`. It holds no grant on objects under `slab/` or `media/`.